An administrator at an architecture practice wants Claude to stop using certain built-in tools while staff write scripts, and has been asking people to decline those calls one by one.

In Claude Desktop on 3P, the key `disabledBuiltinTools` does this centrally: it removes the listed tools from Code sessions. Three details affect the result. A web tool that the administrator removes only outside Code stays available in Code sessions. A `Read(…)` rule in the list applies to Claude's file tools but only in part to shell commands, so it should not be counted on to cover the shell completely. And tools that the inference provider doesn't support are removed automatically, in addition to the list. If the practice runs on Amazon Bedrock, WebSearch is gone from Code sessions even when the administrator never listed it.